**Removing specific-lot disposal rules in TRES Finance**

A TRES Finance user who earlier told the system which acquisition lot a disposal should draw from, and who no longer wants that override of the default costing strategy, needs those spec-ID rules taken away. In the TRES Finance plugin for Claude Code, the tres-cost-basis skill does this by passing a sub-transaction ID, which is mandatory and typed `ID!`, and reading back a `success` field. The mutation that performs the removal is `deleteSpecIdRules`:

```graphql
mutation DeleteSpecIdRules($subTransactionId: ID!) {
  deleteSpecIdRules(subTransactionId: $subTransactionId) {
    success
  }
}
```